**Can I pull a customer's past restrictions from their user profile for a quarterly report?**

Only if you saved them yourself. The `enforcement_actions` field on a Claude Platform user profile lists the enforcement actions (restrictions or bans from Anthropic) that are open at the moment you read it. Once an action ends, it drops off that list, so a restriction that opened and ended earlier in the quarter won't be there.

To keep a history, store the actions as you read them, including each one's `enac_` ID, `type`, `reason`, `opened_at`, and `expires_at`. Anthropic doesn't send webhook events when actions open or end, so collect them by listing your user profiles at regular intervals.